A platform engineer at an online shop has been keeping a handwritten list of things Claude Code must never do on its own: ship to production, hand out access, touch certificates. He wants fewer prompts during long tasks but worries about the items on that list.

Claude Code's auto mode, a permission mode where a classifier model reviews actions in your place, already covers them. Its classifier blocks these by default:

- Production deploys and migrations
- Mass deletion on cloud storage
- Granting IAM or repo permissions
- Modifying shared infrastructure
- Writing to a secret manager
- Changing DNS records or TLS certificates
- Toggling, ramping, or deleting a production feature flag

He can switch into auto mode with Shift+Tab in the CLI, the mode indicator in VS Code, or the mode selector in Desktop. To block specific tools as well, he can add permission rules on top of the mode.